**What happens right after a connector is submitted to the Connectors Directory**

Once an author finishes submitting a remote MCP server or MCP App in the developer portal at claude.ai/directory/manage, an automated check follows: Anthropic runs a scan of the submission for compliance with its policies. The usual outcome, applied by default, is that the submission is approved for Claude's Connectors Directory as a Community connector. Verified is a different label, which a Community listing can go on to receive. A human reviewer looks at some submissions in addition to the automatic scan.